**So I sent `user.define_outcome` to my Claude Managed Agents session and got two `span.outcome_evaluation_end` events back. Is that a duplicate delivery?**

Look at the first one's result, because each end event closes one evaluation cycle and there can be several cycles. An outcome is what you define for the agent to work toward. In the Managed Agents beta, its evaluation is announced by `span.outcome_evaluation_start`, emits `span.outcome_evaluation_ongoing` as a heartbeat while in progress, and finishes a cycle with `span.outcome_evaluation_end`.

A result of `needs_revision` means a further cycle follows, which would explain a second end event. The other four results are terminal: `satisfied`, `max_iterations_reached`, `failed` and `interrupted`. Keep listening after `needs_revision`, and treat evaluation as over when one of those four arrives.